**Credentials obtained via MCP URL mode elicitation**

Credentials obtained via URL mode elicitation, where a Model Context Protocol (MCP) server sends a user to an external URL, are distinct from the credentials the MCP client uses for the MCP server. Specification version 2026-07-28 sets firm rules for them. Third-party credentials MUST NOT transit through the MCP client, and the MCP server MUST NOT transmit credentials obtained through URL mode elicitation to the client. The client must never see them, which protects the security boundary.